**How little is needed to start mapping a course**

A teacher whose course plan is still only a set of topics, each paired with a week number, already has sufficient material to get a prerequisite map. That bare outline counts as the working syllabus. It has to be attached to the conversation, for instance as a PDF, because the syllabus is the one required piece of context when asking Claude to chart how course topics depend on each other.